**Q: When an automatic raise on a member's spend limit ends, how do I know what they'll drop back to, and which request caused the raise?**

Both answers are in the read-only `auto_raise` block of the `anthropic_beta_spend_limit` Terraform resource from Anthropic's provider. `reverts_to` tells you what the revert will do, and there are two outcomes. Either the member's earlier per-user amount is restored, or this limit is removed so that an inherited limit applies again. To trace the cause, read `spend_limit_increase_request_id`. It holds the tagged ID, of the form `slir_...`, of the spend-limit increase request whose automatic approval set the limit. Only a Claude Enterprise member's per-user limit can have an automatic raise.